With a file uploaded and its object stored in `$file`, the next step is a question about it. The file reference and the instruction travel together in one user turn, the reference as a `document` block and the instruction as a `text` block. For Claude Files API files in the Anthropic PHP SDK, version 0.43.0 or later with no beta header, the request goes through `$client->messages->create()`, shown here with `claude-opus-5-6`.

```php
$message = $client->messages->create(
    model: 'claude-opus-5-6',
    maxTokens: 1024,
    messages: [['role' => 'user', 'content' => [
        ['type' => 'document', 'source' => ['type' => 'file', 'fileID' => $file->id]],
        ['type' => 'text', 'text' => 'Summarize this document.'],
    ]]],
);
```